Prompt caching is the first Claude API cost lever to apply, and it stays on, because it changes only what you pay for tokens you were already sending. Input, loop and output management come next; they alter what the model sees or keeps, and they hurt quality only when overshot. Effort and model selection come last, since they change what the model is able to do.